**Q: How do I scale Binder Gauntlet onto our Slurm cluster, and has anyone done it on their own cluster yet?**

Use Route B of Anthropic's `binder-gauntlet` skill, which submits each GPU step as a batch job to a Kubernetes or Slurm cluster. Claude Code runs wherever `kubectl` or `sbatch` runs. It writes and submits one job per tool per batch, reads the logs and result tables, and decides what to run next. The design brief and the checks stay the same. The guide says the route is documented in `cluster/README.md` but has not yet been run on a customer's own cluster. It advises moving only after Route A, the setup on a GPU machine you control, has proven your `TOOLS.md`, the file that tells Claude how to call each tool.